The dcf-model skill from Anthropic's anthropics/financial-services repository tells Claude to build the sensitivity tables of a discounted cash flow model as simple grids of regular formulas, written with the Python library openpyxl. Excel's Data Table feature is ruled out because it requires manual intervention and cannot be automated via openpyxl. The skill also sets a delivery condition: the tables must work immediately when the model is opened, with no manual steps required from the user.